**Q: I wrote my own loop that retries on a different model when Claude declines. Can the API do that server-side?**

Yes, through the opt-in `fallbacks` parameter of the beta Claude Messages API (`POST /v1/messages`). When the requested model declines for policy reasons, the server retries on one or more substitute models that you list. Entries are tried in order: if the first also declines, the second is tried, and so on.

```json
{
  "fallbacks": [
    {"model": "<first substitute model>"},
    {"model": "<second substitute model>"}
  ]
}
```

Some models don't support fallbacks, and on those a list of fallback models returns a 400 error. You also can't combine `fallbacks` with `fallback_credit_token`.